**Prompt Review: A Lisbon Itinerary Request to Claude**

Draft submitted for review:

```
Plan my trip to Lisbon. I like food and museums.
```

**Comment 1: scheduling inputs are missing.** The destination is there, but the trip length is not. Claude also needs the practical details that drive scheduling decisions: travel pace, group size and budget.

**Comment 2: the interests are generic categories.** Claude searches the web for current recommendations and then filters them through your specific criteria instead of listing every attraction. "Food and museums" gives that filter little to work with. Name the experiences, neighborhoods or styles you care about.

**Comment 3: no output format.** Claude delivers the day-by-day plan in an editable format with realistic timing, actual walking distances and backup options. You can shape it further by asking for a Word document designed for mobile use and listing its contents, including thumbnail photos paired with clickable gallery links.

**Comment 4: nothing can be checked.** Requesting sources lets you verify each recommendation and look up further details later.

Revised version:

```
Create a 5-day itinerary for a solo, mid-budget visit to Lisbon in early June. I walk 8-10 miles daily. I want neighborhood restaurants where locals eat and only exceptional museums like Gulbenkian.

Create a Word document designed for mobile use: day-by-day timing, addresses, alternatives when places are full, daily budget estimates, and neighborhood context. Include small thumbnail photos (160x120px) paired with clickable links to photo galleries.

Include sources for your recommendations—which blogs, reviews, or websites you're pulling from.
```